Claude Platform on AWS lists seven models with preserved thinking, and the list is identical for the Messages API and Managed Agents. It contains Claude Fable 5.2, Claude Fable 5.1, Claude Opus 5.6, Claude Opus 5.5, Claude Sonnet 5.6, Claude Sonnet 5.5, and Claude Haiku 5.5. Neither Claude Mythos 5.2 nor Claude Mythos 5.1 is included. The feature itself determines whether a thinking block, the reasoning from an earlier turn that your code sends back, is one the model can use.